The worker-classification skill, from the employment-legal plugin in Anthropic's claude-for-legal repository, states its rationale in one line: "The most expensive classification decision is the one nobody made consciously." In the pattern it describes, someone asks for "a contractor", the engagement starts, and two years later the facts look like employment. For that reason the skill walks the applicable tests on the proposed arrangement before it begins and says when the description doesn't match the intended structure.